**If I run my whole site through `aio-answer-first-rewrite`, it promises to get me ranked in AI results, doesn't it?**

No, that is mistaken on two counts. First, `aio-answer-first-rewrite`, a skill in the Automations.app AEO & AI Overview Optimizer plugin for Claude, works on a limited page section that you supply, so its described scope is much smaller than a whole site. Second, the plugin's listing says that the skill rewrites without making AI-only ranking promises. Its stated aim concerns readers: after the rewrite, they should be able to understand the direct answer, the evidence, the exceptions and the next steps. The listing adds that the rewrite does this without sacrificing nuance.